**Can I restrict memory version history to a date range? Are the boundaries included?**

You can, and both boundaries count. List Memory Versions (`GET /v1/memory_stores/{memory_store_id}/memory_versions`), in beta on the Claude API, accepts two optional query parameters in date-time format. `created_at[gte]` returns versions created at or after the time you give, and `created_at[lte]` returns versions created at or before it.

Since each bound is inclusive, a version written at exactly `2026-03-15T10:00:00Z` matches `created_at[gte]` set to that time and also matches `created_at[lte]` set to that time. Supply one parameter for an open-ended range, or both to define a window.